**Q: I'm porting a Python service from `AnthropicBedrock` to `AnthropicAWS`. We never set a region before, so I assume it still lands on `us-east-1`?**

No. That fallback belongs to `AnthropicBedrock`, the client for Amazon Bedrock. `AnthropicAWS`, the Python client for Claude Platform on AWS (the Anthropic-operated service on AWS infrastructure), does not pick a region for you. You have to name one, either in the `AWS_REGION` environment variable or as a constructor argument. If you leave it out, building the client throws an error and no request goes out.

```python
from anthropic import AnthropicAWS

# AWS_REGION and ANTHROPIC_AWS_WORKSPACE_ID must be set
client = AnthropicAWS()
```

Check your deployment's environment for the workspace ID too, since it is also required and also has no default.